Versioning, the lifecycle rules, and the bucket policy together determine how `slab/` object versions are protected in Amazon S3 customer-owned storage for the Enterprise Frontier Safeguards (EFS) beta. The policy's `NobodyHardDeletesSlabVersions` statement blocks direct permanent deletes under `slab/`, and only the lifecycle rules can remove versions there while versioning is on. A security reviewer checking who can edit these settings will find that none of the three can be modified by Anthropic's roles.